# Design note: where Compliance API setup happens in Claude Enterprise

Teams building on the Compliance API in Claude Enterprise often look for their parent organization in Claude Console and fail to find it. The absence is expected. The parent organization exists to centralize identity across all linked organizations, and it runs no workloads of its own. Claude Console never displays it. The only entries there are the Claude Console organizations linked beneath the parent, which is why the parent is missing when someone creates an Admin API key.

That structure shapes three parts of an integration plan.

**Enablement.** The primary owner turns the Compliance API on, and one action covers all linked organizations. Under Centralized Management, a parent organization owner performs this step.

**The full-access credential.** Broad access comes from claude.ai rather than Claude Console. There, the primary owner or an organization owner creates a Compliance Access Key. This key type opens the Activity Feed (the record of who did what and when) along with chats, files, projects, sessions, users, organization metadata, and organization settings.

**Scope selection.** Two read scopes divide the content and directory endpoints:

| Scope on the Compliance Access Key | What it reads |
| --- | --- |
| `read:compliance_org_data` | Organizations, roles, groups, effective organization settings |
| `read:compliance_user_data` | Chats, files, projects, project attachments, sessions, users, group members |

Groups and group members fall on opposite sides of the split. A tool that lists groups and then lists the people in each group needs both scopes. Deletes are separate again and require `delete:compliance_user_data`.